**Self-test: five questions on the Claude Mythos 5 specification**

Answer each question before reading the response beneath it.

**1. A request sent through Amazon Bedrock names the model `claude-mythos-5`. Is that the right ID?**
No. Amazon Bedrock uses `anthropic.claude-mythos-5`. The unprefixed `claude-mythos-5` is correct on the Claude API, on Microsoft Foundry, and on Claude Models on Google Cloud in both its Google managed and Anthropic managed forms.

**2. Can Claude Mythos 5 read a screenshot of a log console? Can it return an image?**
It can read the screenshot, because it accepts text and images as input. Its output is text only.

**3. How much can go in, and how much can come out?**
The context window holds 1M tokens. Output is capped at 128K tokens, which is the limit of the synchronous Messages API.

**4. A Claude API request to Claude Mythos 5 sets no effort value. What applies?**
The effort parameter, which steers how much the model thinks, defaults to `high`. Thinking on this model is adaptive and always on. Claude Opus 5.6, Claude Sonnet 5.6 and Claude Haiku 5.5 default to `medium` instead.

**5. Which of those four models has the earliest knowledge cutoff?**
Claude Mythos 5 does. Its reliable knowledge cutoff, the date through which a model's knowledge is most extensive and reliable, is January 2026, and its training data cutoff is the same month. Claude Haiku 5.5 reaches June 2026, while Claude Opus 5.6 and Claude Sonnet 5.6 reach October 2026.